A service account in Anthropic's Workload Identity Federation (WIF) is the non-human identity that a federated token acts as. Its ID starts with `svac_`. To create one through the Admin API, give it a name and set `organization_role` to `developer`. The call requires an OAuth bearer token with the `org:admin` scope. In the Python SDK:

```python
client = anthropic.Anthropic()

service_account = client.organization.service_accounts.create(
    name="inference-worker", organization_role="developer"
)

print(f"id: {service_account.id}")
print(f"name: {service_account.name}")
```